**I was told that every new route on a Claude Enterprise MCP tunnel means a certificate renewal, so I booked time with our PKI team. Is that needed?**

Possibly not. It depends on which kind of server certificate the tunnel's proxy has. Each route (a name mapped to an internal MCP server) brings a new hostname, and the certificate must cover it.

A wildcard certificate already does, so nothing changes. The certificate from the tunnel's setup component is a wildcard, and any other wildcard certificate on the proxy works the same way. Only a non-wildcard certificate needs work: renew it with one that also covers the new route's hostname. Run this check first, on each cluster or host that runs the tunnel stack.